Claude for Healthcare is a plugin published in the GitHub repository anthropics/healthcare. It is one plugin for healthcare work, and it bundles skills for four areas: payer, provider, pharma and general engineering. Hosted MCP servers come connected to it. The repository's README explains why bundling this much into one plugin is affordable: skills load only when they are relevant, so, in its words, "the bundle stays cheap."